`managed-settings.d/` is a drop-in directory that Claude Code, Anthropic's terminal-based coding tool, added in version 2.1.83. It sits alongside the `managed-settings.json` policy file and lets separate teams deploy independent policy fragments, which Claude Code merges alphabetically. The same release introduced the `disableDeepLinkRegistration` setting. That setting prevents Claude Code from registering the protocol handler for `claude-cli://` deep links.